**Is there a way to retrieve Claude Code sessions that our developers run on their laptops?**

*We're on Claude Enterprise, and I'd like to know which endpoints to look at and whether I need a new kind of key.*

Use the Compliance API's local session endpoints. A local session is one that a user runs on their own machine or in a Claude add-in while signed in with their Claude Enterprise account. The endpoints return Cowork, Claude Code, and other sessions of that kind. Your existing Compliance Access Key works, provided it carries the `read:compliance_user_data` scope. Note the sign-in condition: a Claude Code session authenticated with a Claude Console Developer API key is not captured. The endpoints are stable for Cowork, Claude Code, and Claude for Microsoft 365 sessions.